Because the server certificate in MCP Tunnels (private beta) is a wildcard covering every subdomain of the tunnel, connecting a further internal MCP server leaves the certificates and the cloudflared agent untouched. The new server's tunnel hostname must be registered in Claude, and before that the gateway has to load the updated config. Docker Compose deployments do this with `docker compose restart mcp-gateway`, and Helm deployments with `helm upgrade`. The config change being loaded is one new entry, such as `search: http://search-mcp.internal:8080`, under the MCP Gateway's `routes`.